**`include_archived` in List Project Tag Keys**

`include_archived` is an optional boolean query parameter of List Project Tag Keys (`GET /v1/organizations/apps/project_tag_keys`) in the Claude Admin API, which is in beta for eligible Claude Enterprise organizations. It decides whether archived tag keys appear in the results. The default is `false`, so a request that omits the parameter leaves archived keys out. Setting it to `true` includes them. When paging through results, each request with a `page` cursor must repeat the same `include_archived` value, or it returns `400`.